Months ago, a backend developer at a supply-chain chatbot vendor wrote code that flags clients for zero data retention (ZDR) with Anthropic. A ticket now asks for the same automation for Anthropic's frontier safeguards program, and the estimate assumes a brand-new integration.

The estimate can shrink. On Claude Platform, marking a user profile as eligible for Enterprise Frontier Safeguards (EFS) uses the same API request as marking it for ZDR. A user profile is the record that represents one customer.

The sequence depends on whether the client already has one. If it doesn't, the code creates a user profile and then marks it, or does both in a single request. If the profile exists, only the marking request is needed. Either way, the user profile ID gets stored with the vendor's customer record.